AI Management Systems is the subject of one of Anthropic's compliance credentials for commercial offerings like Claude for Work and the Anthropic API, and that credential is ISO/IEC 42001:2023. It should be kept apart from ISO 27001:2022, which Anthropic also maintains and which concerns Information Security Management. Someone who wants further detail on either credential can visit Anthropic's Trust Portal, where copies of compliance documentation are requested.